`PATCHES.md` is the one-page index of a fix job in the Claude Security plugin for Claude Code. It lists the patches written, each noted as verified by a panel of agents, with a coverage caveat flagged when `untested` is true (no test in the project's own suite exercises the patched code). It also lists the units that got no patch, saying after how many attempts or that the finding was not confirmed, and why. The paths the reviewers set aside and the apply instructions complete it.